`agent-email-inbox` is one of the skills in the Resend plugin for Claude. Its description says to use it when building any system where email content triggers actions. The examples it names are AI agent inboxes, automated support handlers, email-to-task pipelines, and any workflow that processes untrusted inbound email. In each of these, what arrives in a message causes the system to do something.